**Timeline: AI at Balyasny Asset Management, as told in September 2026**

Balyasny Asset Management (BAM) manages roughly $38 billion as a global, multi-strategy investment firm, and its team numbers roughly 2,000 investment professionals and staff. This sequence comes from Chief AI Officer Charlie Flanagan's interview with Anthropic about evaluating and governing Claude Fable 5, published September 17, 2026.

**Years earlier.** BAM invested in robust evaluation systems. As a result, the firm tests new models on thousands of real-world financial tasks with verifiable outcomes, spanning equities, macro and commodities, in place of general benchmarks or isolated demonstrations. Flanagan credits this for data-driven model choice and routing and recommends the investment to all enterprises.

**A year before the interview.** Merger-arbitrage analysis of announced deals was fragmented across manual research and separate tools. The work used to take three to five days.

**During 2026.** The firm moved, in Flanagan's account, from AI that searches to AI that does work. Harnesses around the models, such as Claude Code, were key: BAM could give an AI an outcome instead of a prompt and let it continue until finished.

**The six months before the interview.** BAM had been building BAMAgent, its internal platform for securely deploying agents into approved enterprise workflows with only the tools and systems they need.

**At the time of the interview.**
- BAMAgent supported thousands of autonomous agents working 24/7.
- Agents built the initial merger-arbitrage package, covering likelihood and timing of close, key economic and legal terms, conditions, milestones and areas needing investor judgment. The work took less than a day, with roughly 30 minutes of agent time and human review before any material output was relied on.
- Investment teams used Claude Fable 5 as their go-to frontier model for systematic and coding work, with guidance on when to choose other models based on efficiency and cost.